A history lecturer reads a stack of take-home essays and suspects that many were drafted by a chatbot. She wonders whether stricter policing is the only response. Jeff Rubin, Senior Vice President and Chief Digital Officer at Syracuse University, addressed this worry in Anthropic's customer Q&A about the university's rollout of Claude, and he located the problem in the assignment. A plain written task such as "write me a paper on this aspect of World War II," he argued, is "begging for people to use AI to answer it." He added that he did not mean this as a criticism of faculty. His answer to concerns about cheating was that the university has to show faculty how to change assessment in the age of AI. In Rubin's view, the lecturer's first step would be to rethink how she assesses students.